**Q: Our inference provider gives Claude no web search. Can we add search to Claude Desktop on 3P without building our own MCP server?**

Yes. Claude Desktop on 3P (the third-party deployment of the app) bundles a web search connector. To turn it on, add an entry to the `managedMcpServers` managed-configuration key and set `server` to `websearch`. The `server` field takes the place of a transport. In the in-app configuration window, this entry type is labelled **Web search**.

```json
{
  "name": "web-search",
  "server": "websearch",
  "provider": "brave",
  "headersHelper": "/opt/example/search-auth.sh"
}
```

The searches run from the user's device. The connector is meant for inference providers that lack built-in search, so deployments on the Anthropic API or Vertex don't need it: the model's built-in web search is available there.